**Beta namespace, ordinary request**

A Python developer may see `client.beta.messages.tool_runner` and `BetaLocalFilesystemMemoryTool` in sample code and start hunting for a header value to send. The tool itself needs none. Those names show where Anthropic's SDKs place the helper classes and the tool runner, which is the beta namespace. The underlying feature is the Claude API memory tool, type `memory_20250818`, and a plain `client.messages.create` call can declare it with no beta header at all.